**I figured older Claude models would just ignore `inference_geo` if they don't support it. Safe assumption?**

No. The parameter, which selects where inference runs (`"us"` for US-only, `"global"` by default), is supported starting with Claude 4.6. Send it to an earlier model, such as Claude Opus 4.5 or Claude Haiku 4.5, and the request fails with a 400 error instead of being processed. If your code routes between model generations, for instance falling back from Claude Sonnet 4.6 to Claude Haiku 4.5, omit the parameter for the older one. Billing follows the same line: models earlier than Claude 4.6 always use standard pricing, so the 1.1x multiplier for US-only inference never applies to them.